The SDK's thread helper reacts to a server-side fallback by opening a new message thread. It sends the full conversation, with the fallback model's response and your next message, in a new create request and keeps the server-side fallback beta header. Hand-written code can do the same on the Claude API. The alternative is to stay on the fallback model: create a thread whose `model` is the one in the `fallback_message` entry of `usage.iterations`, and leave `fallbacks` out. Message threads are in beta, and every request needs the `message-threads-2026-08-12` header.